A researcher runs overnight jobs that sometimes meet "overloaded" responses, and he would like the waits between retries to be able to grow longer. His jobs also involve a long text file that Claude needs to see whole.

Claude Code 2.1.296 added something for each problem. For an overloaded request, which carries status 529, this environment variable sets a longer maximum delay for the retry backoff:

```
CLAUDE_CODE_OVERLOADED_RETRY_MAX_DELAY_MS
```

He sets it in the environment of his overnight runs.

For the file, the Read tool gained an `allow_large` option. It lets Claude read a text file past the usual size limits in one call. Two conditions apply: Claude needs the whole file, and the context has room for it. The option is described for text files, which matches the researcher's case.